**`npm run test:live` for the reference S3 session store**

`npm run test:live` in `examples/session-stores/s3` runs the live tests of the reference S3 session-store adapter for the Claude Agent SDK for TypeScript. A local MinIO server can be the backend, with a bucket created through `minio/mc`. After `npm install`, the tests read four variables: `SESSION_STORE_S3_ENDPOINT`, `SESSION_STORE_S3_BUCKET`, `SESSION_STORE_S3_ACCESS_KEY` and `SESSION_STORE_S3_SECRET_KEY`.

```bash
docker run -d -p 9000:9000 minio/minio server /data
docker run --rm --network host minio/mc \
  sh -c 'mc alias set local http://localhost:9000 minioadmin minioadmin && mc mb local/test'

cd examples/session-stores/s3
npm install
SESSION_STORE_S3_ENDPOINT=http://localhost:9000 \
SESSION_STORE_S3_BUCKET=test \
SESSION_STORE_S3_ACCESS_KEY=minioadmin \
SESSION_STORE_S3_SECRET_KEY=minioadmin \
  npm run test:live
```